An auditor's assistant collects four gripes from colleagues using the TRES Finance plugin for Claude Code: a skill throws an error, someone wants a capability the plugin lacks, an output works but is awkwardly formatted, and a TRES query came back missing fields. The plugin's `tres-request-skill-update` skill places each in a different category.

A Bug report covers something broken, erroring or producing wrong results, so it takes the error. A Feature request is for a new capability that doesn't exist yet. An Improvement is for an existing feature that works but could be better in UX, formatting, flow or performance, which fits the awkward output. An MCP / data issue applies when the TRES MCP, which supplies the plugin's TRES tools, returns wrong data, misses fields or behaves unexpectedly.